**One rule is flagged and its twin is not**

Mateo, a freelance web designer, has two similar permission rules in Claude Code: a deny rule `Write(docs/**)` and an allow rule `Write(src/**)`. Starting an interactive session shows only one row below the startup banner:

```text
⚠ Deny rule Write(docs/**) never matches · use Edit(docs/**)
```

He concludes that the allow rule is fine, but both have the same flaw. Claude Code checks file permissions against `Edit` and `Read` rules only and never consults a path rule on `Write`, `NotebookEdit`, `MultiEdit` or `Glob`. In an interactive session, only deny and ask rules of this shape get a row; an allow rule gets none. The full warning goes to the debug log.

Mateo locates each rule with `/permissions` and rewrites them as `Edit(docs/**)` and `Edit(src/**)`. Before v2.1.305, an interactive session printed the full warning on stderr.